**Q: Minimum config for a stdio MCP server in the TypeScript Agent SDK? Is `type` mandatory?**

Only `command`, a string, is required. `type` is optional for this kind of server, and its one value is `"stdio"`. The full shape of `McpStdioServerConfig` is:

```typescript
type McpStdioServerConfig = {
  type?: "stdio";
  command: string;
  args?: string[];
  env?: Record<string, string>;
  timeout?: number;
  alwaysLoad?: boolean;
};
```

So `args` (an array of strings), `env` (string keys mapped to string values), `timeout` (a number) and `alwaysLoad` (a boolean) can all be left out. Don't carry the habit over to the other MCP server configs in the SDK: the SSE, HTTP and in-process configs each require `type`.